Claude Platform OAuth, the service that Linked billing belongs to, is a Beta Service. That label means it is prerelease software, offered under the developer's agreement with Anthropic (the Commercial Terms of Service, for example) together with the Service Specific Terms. While the beta lasts, its endpoints, parameters and behavior can change, and Anthropic cautions that it might not be suitable for production use.